**The field is called `subject_prefix`, so doesn't it always need a wildcard at the end?**

It doesn't. In a Claude API federation rule for SPIFFE workloads, `subject_prefix` takes either an exact SPIFFE ID or a value with a trailing `*`. Choose the narrowest form that fits your use case.

To pin the rule to a single workload, give the full ID with no `*`:

```json
"subject_prefix": "spiffe://prod.example.com/ns/inference/sa/worker"
```

To cover every workload registered under one namespace, end at the path segment:

```json
"subject_prefix": "spiffe://prod.example.com/ns/inference/*"
```

Use the second form only if all workloads under that path should map to the same Anthropic service account. Set `audience` in the `match` block in both cases.